"Off" and "Open" are the two ends of the Publishing setting in Claude Enterprise, which governs member submissions of skills and plugins to the organization library. With "Off", members can't submit anything, although Owners can still add skills for the whole organization directly. With "Open", what members submit can publish without review. The third value, "Requires review", holds submissions for approval.